A copywriter has just been handed a new account with nothing but the company's web address. She needs to understand how the company sounds, who it sells to and what it promises, and her designer colleague wants its palette and typefaces. Brand DNA, a feature of the QuickDesign CLI (`@quickdesign/cli`), addresses both needs from a website.

It has two levels. The lighter one scrapes the site's colors, fonts and logo, which serves the designer. The full Brand DNA extraction, which QuickDesign's README describes as Claude-streamed, pulls out the brand's voice, audience and offer, which serves the copywriter. She runs the full extraction by passing the site's address:

```bash
quickdesign brand dna https://kizik.com
```

The address shown is the README's example, and she replaces it with the new client's site.